**Our Owner revoked the setup token on our Claude Enterprise MCP tunnel. That undoes anything done with it, correct?**

It doesn't. A certificate authority (CA) that the token added stays on the tunnel after revocation, so audit the list once for each token.

Print the CA fingerprint of every install of the tunnel, including stopped installs and any that share a cluster or host. On Helm, use each install's own name and cluster context. On Docker Compose, use its own deployment directory. Then ask the Owner to compare the fingerprints with **Certificates** on the tunnel's page.

Two details affect the comparison: an added host uses its first host's CA, and a forward proxy's CA isn't expected among the listed ones.